**`custom_id` and `params` in a Message Batches request**

`custom_id` and `params` are the two keys of each request object in a Message Batch. The `custom_id` labels the request, and it can be a descriptive string such as `"simple-question"`, `"image-analysis"`, `"system-prompt"` or `"multi-turn"`. The `params` object holds Messages request parameters, including `model`, `max_tokens`, `messages` and, optionally, `system`. In Python, these objects form the list passed to `client.beta.messages.batches.create`, the beta-namespace method of the Message Batches API.

```python
request = {
    "custom_id": "simple-question",
    "params": {
        "model": "claude-sonnet-5-5",
        "max_tokens": 1024,
        "messages": [{"role": "user", "content": "What is quantum computing?"}],
    },
}
```